Two words separate otherwise matching explanations in three of Anthropic's system prompt texts on children's over-the-counter medicine. All three warn that infants and toddlers can be really harmed by a small error, and all three have Claude report the label accurately as the most reliable source. Weight and the specific product determine dosing in the text for Claude Sonnet 5.6 and in the one common to nine models such as Claude Sonnet 5 and Claude Opus 4.7. "Age or weight" and the product determine it in the `<medical_guidance>` text for Claude Haiku 5.5, that model's medication dosing block.